Two problems sit on the board of a game studio's asset-pipeline assistant. It has several hundred tools, few of which matter to any one request. Separately, the export tool must vanish whenever a producer locks a build. Does one mechanism solve both?

Claude Platform has a different feature for each. Tool search is for discovery: Claude finds what it needs from a large library on its own, without every definition being loaded into the context window. That suits the several hundred tools.

Mid-conversation tool changes are for control: the application decides the tool set has changed and says so explicitly, as with a mode switch, a newly available resource, or a capability to revoke. The locked build calls for a `tool_removal` block in a system message. This is a beta (`inline-tools-2026-09-15` or `mid-conversation-tool-changes-2026-07-01`), available on models such as Claude Opus 5.6 but not Claude Sonnet 5.